**Subagent directory watching in Claude Code**

Claude Code watches two subagent directories, `~/.claude/agents/` and `.claude/agents/`. After you add or edit a subagent file on disk, or have Claude write one, the change is detected within a few seconds and the next delegation uses the updated definition without a restart.

Two cases still call for restarting:

- `.claude/agents/` inside a directory added with `--add-dir` or `/add-dir` isn't watched.
- A session launched with `--disable-slash-commands` doesn't watch these directories at all.